One server at a small museum hosts the ticketing database, a shared drive of staff files, and now an agent that checks how partner sites list the exhibitions. The developer also gave the agent a file-conversion tool on the same machine.

The browser use tool (`browser_toolset_20260801`) fits the task, but your application runs every call in its own browser, so the placement is yours to secure. Move the browser and the executor (the code that carries out Claude's calls) into a dedicated container or virtual machine with minimal privileges. Start the browser with a fresh profile that holds no credentials. Give the environment no access to sensitive filesystems or internal networks, which here rules out the staff drive and the ticketing database. The file-conversion tool needs the same treatment: any tool run alongside the browser should be isolated in the same way.